**The `unit-economics` command in Claude for Financial Services**

Anthropic's GitHub repository `anthropics/financial-services`, titled Claude for Financial Services, includes vertical plugins: skills, slash commands and data connectors bundled by financial-services vertical. The private-equity plugin contains a slash command named `unit-economics`. It is defined in `plugins/vertical-plugins/private-equity/commands/unit-economics.md`, and the whole file is short:

```markdown
---
description: Analyze unit economics (ARR cohorts, LTV/CAC, retention)
argument-hint: "[company name or path to data]"
---

Load the `unit-economics` skill and analyze customer economics, ARR cohorts, net retention, and revenue quality.

If a company or file is provided, use it. Otherwise ask the user for the target and available data.
```

The header holds two fields. The `description` field summarizes the command's purpose; in it, ARR stands for annual recurring revenue, and LTV/CAC is the ratio of customer lifetime value to customer acquisition cost. The `argument-hint` field shows that the command accepts either the name of a company or a path to data.

Below the header come the instructions for Claude. The first one directs Claude to load a skill that shares the command's name, `unit-economics`, and then names four subjects of analysis: customer economics, ARR cohorts, net retention and revenue quality. The second one covers input. When the user supplies a company or a file, Claude is told to work from it. When the user supplies neither, Claude is told to ask for the target and for the data that is available.

The repository's README states that nothing in the repository constitutes investment, legal, tax or accounting advice.